**Q: Quickest way to tell whether our org is reconciled in a TRES Finance Ledger Reconciliation report? I assume it's the Check row on the Summary tab.**

A: That's the right place. The Summary tab of the Ledger Reconciliation report has 12 attribute rows, and the playbook of the TRES Finance plugin's `tres-report-analyzer` skill names **Check** as the key one. If the Running check and the Historical check are both zero, the organization is fully reconciled. The playbook has Claude read all 12 rows, then report three things from the tab: the total Running Fiat closing balance, the total Historical Fiat closing balance, and whether the check passes.